# The agent object on Amazon Bedrock and its two IAM roles

A call to Get Agent (Amazon Bedrock), a beta endpoint of the Claude API, returns a `BetaManagedAgentsBedrockAgent` object. This type represents a Managed Agents `agent` on Amazon Bedrock.

The example 200 response has eighteen top-level fields, which are easier to learn in groups:

- Identity and labels: `id`, `type` (with the value `"agent"`), `name`, `description`, `metadata` and `resource_arn`.
- History: `created_at`, `updated_at`, `archived_at`, `created_by` and `version`.
- Configuration: `model`, `system`, `tools`, `skills`, `mcp_servers`, `multiagent` and `execution_identity`.

Two of these fields hold an AWS Identity and Access Management (IAM) role in the example, and they differ in shape. The first, `created_by`, identifies who created the agent:

```json
"created_by": {
  "arn": "arn:aws:iam::111122223333:role/ExampleRole",
  "role_id": "AROAEXAMPLEID",
  "type": "role_actor"
}
```

The second, `execution_identity`, names a different role:

```json
"execution_identity": {
  "role_arn": "arn:aws:iam::111122223333:role/ExampleAgentRole",
  "type": "aws_role"
}
```

Both objects refer to the role by its Amazon Resource Name (ARN), but the key differs. The creator record stores the ARN under `arn`, adds a `role_id`, and has the type `role_actor`. The execution identity stores the ARN under `role_arn`, has the type `aws_role`, and shows no role ID in the example. The two example ARNs belong to the same account number, `111122223333`, yet they end in different role names, `ExampleRole` for the creator and `ExampleAgentRole` for the execution identity.